**Q: I'm new to the Zoom Meeting SDK and want my Linux bot to save the meeting's sound to disk. What do I need to write?**

You write a small delegate class and register it. The Zoom plugin's Meeting SDK Linux guide derives the class from `IZoomSDKAudioRawDataDelegate` and overrides `onMixedAudioRawDataReceived(AudioRawData* data)`. Each call appends the buffer from `GetBuffer()` to a file, using `GetBufferLen()` as the length. Registration goes through the helper that `GetAudioRawdataHelper()` returns:

```cpp
class AudioRecorderDelegate : public IZoomSDKAudioRawDataDelegate {
    std::ofstream audioFile;

    void onMixedAudioRawDataReceived(AudioRawData* data) override {
        audioFile.write((char*)data->GetBuffer(), data->GetBufferLen());
    }
};

auto* audio_helper = GetAudioRawdataHelper();
audio_helper->subscribe(new AudioRecorderDelegate());
```

The guide's bot subscribes after joining and starting raw recording.